Deleting the storage destination stops being possible for a platform as soon as a workspace has used a customer's bucket. A business that serves customers with Claude can raise this with a customer before setup, because the customer should expect to retain the bucket and any key, and to leave Anthropic's access to each in place. The limit belongs to the customer-held bucket arrangement in Enterprise Frontier Safeguards (EFS), where the bucket is in Amazon S3 or Google Cloud Storage.